**Need exact JSON: Claude Managed Agents agent, model requests served from the US only. Any preconditions?**

Set the agent's `model` field to this object:

```json
{"id": "claude-opus-5-6", "inference_geo": "us"}
```

The `inference_geo` value is a pin: it fixes the geography that serves the agent's model requests. It has to be permitted by the workspace allowlist, `allowed_inference_geos`. Managed Agents compares the pin against that allowlist at three points: when the agent is saved, when a session is created from it, and on every turn the session serves. A successful save therefore doesn't settle the matter, because the allowlist must keep permitting `"us"` for as long as the agent is in use. The model also has to support geographic inference pinning, or the request returns a 400 error.